The PaidSync plugin in the Claude marketplace sets a condition on changes to the accounts that it connects. Claude is instructed to change an account only after the user says yes. PaidSync links Claude to the user's own ad accounts on Google Ads, Meta, LinkedIn, TikTok, Microsoft Advertising and other platforms, and its listing states the rule this way: "Claude is instructed to change an account only after your yes."